**Acknowledge only after the event is safe**

Consider an endpoint that confirms receipt of an MCP event and crashes before storing or relaying it. The server has no reason to resend, and the only way back is the resume cursor that the client last saved, which may be older than the lost event. The at-least-once guarantee of webhook mode reaches from server to endpoint and no further. That is why the MCP Events Extension (SEP-3415, created 2026-10-05) recommends durable persistence or forwarding first, and only then the acknowledgement, which is any `2xx` status.